**Decision Guide: What to Ask Claude with the Shortcut Plugin**

The Shortcut plugin, found in the Claude marketplace at claude.com/marketplace/plugins/shortcut, lets users manage Shortcut stories, epics, iterations, docs and workflows through natural-language requests to Claude. Its listing suggests five example requests, and each suits a different situation.

- **When the state of the sprint is unclear**, ask Claude what's left in the current sprint.
- **When choosing what to fix next**, ask it to find the open bugs assigned to you.
- **When a bug report comes in**, ask it to file a story from the report and add that story to this sprint.
- **When catching up on a story**, ask for a summary of the discussion on it.
- **When the week is ending**, ask for draft release notes built from everything your team finished this week.

Most of these requests depend on information already in Shortcut, and the listing names twelve retrieval tools, each starting with `get`. For iterations there are `get_current_iterations`, `get_upcoming_iterations` and `get_iteration`. For stories there are `get_story` and `get_story_history`. People are covered by `get_member` and `get_team`, and written material and files by `get_doc` and `get_file`. The other three are `get_epic`, `get_objective` and `get_project`.